Flat string attributes have no room for structured settings like `mcp_servers` or `skills`, so the Claude Office add-in needs another way to receive them. The admin hosts an HTTPS GET handler that returns per-user JSON. When the add-in starts, it sends the user's Entra token to that handler, and whatever comes back takes precedence over the manifest and over extension attrs for that user. Anthropic's claude-for-msft-365-install plugin calls this handler the bootstrap endpoint.